**Memory store capacity: 10,000 memories, counted per store**

A memory store in Claude Managed Agents (beta) carries information across agent sessions, and it has room for at most 10,000 memories. The count is not pooled: every store has a limit of its own. This makes the layout of the data a practical decision. A design with a store for each user, a store for shared domain knowledge and a store for project-specific context divides the entries among several limits, so any one of those stores is less likely to fill up than a single general-purpose store.